**Q: I fat-fingered a slash command in Claude Code. The one I wanted was sitting right there in the list, so I hit Enter expecting it to autocorrect, and got "Unknown command". Why didn't it pick the obvious match?**

Being listed and being highlighted are different things in the Claude Code `/` menu. After a typo, Claude Code keeps the close matches visible but highlights none of them. With no highlighted suggestion, `Enter` sends exactly the text you typed, and a misspelled name produces "Unknown command".

To recover without retyping, choose one of the listed matches yourself using `Tab` or the arrow keys. A missing separator doesn't count as a typo: in v2.1.236 or later, matching ignores `:`, `_`, and `-`, so `/adddir` still highlights `/add-dir`.